**Briefing: Claude in the front office of an investment firm**

This briefing covers the four front-office seats in Anthropic's guide "The AI investment firm." A seat is a function at the firm, and for each one the guide's chapter "The new operating model" names the work that Claude takes on and the work that stays with the team.

**Research and diligence.** Anthropic assigns Claude three tasks here: reading filings, model updates and first drafts of notes. The team holds on to the thesis, conviction and management access.

**Quantitative research.** Claude's share consists of data exploration, signal code and backtests. A single item is listed for the people in this seat, which is coming up with new ideas to test.

**Portfolio management and deals.** The morning brief, what-ifs and diligence checks go to Claude. Judgment, market view and the choice of which deals to do are the team's.

**Trading and execution.** Pre-market prep, parsing dealer runs and fill forensics are the tasks that the guide gives to Claude. Pricing, hedging and when to step in stay with the team.

Diligence appears in two places in this arrangement. It is part of the name of the research and diligence seat, while "diligence checks" is listed as a Claude task under portfolio management and deals. In that second seat, Anthropic's guide has Claude run the checks and leaves the decision about which deals to do with people.